Retrieval Augmented Generation (RAG) has a pitfall that follows from its design: the retrieved chunks might not contain all the context necessary to answer the question. RAG gives Claude only selected pieces of a document, so useful information that sits in an unselected piece is absent from the prompt. Developers building a RAG system for Claude have to manage this risk along with chunking and search.